**Replacing hand-rolled requests in a school timetable tool**

At a language school, the scheduling app explains timetable clashes to teachers in plain sentences. The school reaches Claude through Microsoft Foundry, and the app's author has been assembling raw `fetch` calls because he assumed that Anthropic's TypeScript library worked only with the direct Claude API.

Microsoft Foundry is one of the platforms that the Anthropic TypeScript SDK supports. The support ships as a package of its own:

```bash
npm install @anthropic-ai/foundry-sdk
```

Installing it provides the `AnthropicFoundry` client, which he can use in place of his home-made request code. The pattern is the same across cloud platforms: each has a separate npm package with its own client, while `@anthropic-ai/sdk` and its `Anthropic` client serve the direct Claude API. For Foundry, the pair to remember is `@anthropic-ai/foundry-sdk` and `AnthropicFoundry`.